**Planning checklist: before hand-writing a Messages API tool loop with thinking**

A tool loop is the exchange in which Claude requests a tool through the Claude Messages API and your code sends the result back. Settle these points before writing it.

☐ **Confirm the platform.** The stable listings are the Claude API, Microsoft Foundry, Claude Platform on AWS, Amazon Bedrock, Amazon Bedrock (bedrock-runtime), and Claude Models on Google Cloud in both its Anthropic managed and Google managed forms. The pattern is marked ZDR (zero data retention) eligible, with restrictions applying to Covered Models.

☐ **Confirm the model ID.** It should be one of these: `claude-opus-5-6`, `claude-opus-5-5`, `claude-opus-5`, `claude-opus-4-8`, `claude-opus-4-7`, `claude-opus-4-6`, `claude-opus-4-5-20251101`, `claude-sonnet-5-6`, `claude-sonnet-5-5`, `claude-sonnet-5`, `claude-sonnet-4-6`, `claude-haiku-5-5`, `claude-haiku-4-5-20251001`, `claude-fable-5-2`, `claude-fable-5-1`, `claude-fable-5`, `claude-mythos-5-2`, `claude-mythos-5-1`, `claude-mythos-5` or `claude-mythos-preview`.

☐ **Plan to read the raw bodies.** The request and response JSON is worth studying in two cases: when you call the Claude API with no SDK, and when you need to debug what your code transmits.

☐ **Draft the opening request.** It has two jobs, defining the tool and posing the question, and it does them with `model`, `max_tokens`, a `tools` array and a `messages` array:

```json
{
  "model": "claude-opus-5-6",
  "max_tokens": 4096,
  "tools": [{
    "name": "get_weather",
    "description": "Get the weather forecast for a city.",
    "input_schema": {
      "type": "object",
      "properties": { "city": { "type": "string" } },
      "required": ["city"]
    }
  }],
  "messages": [{ "role": "user", "content": "What should I pack for Lands End today?" }]
}
```

☐ **Keep that body.** The second request of the loop repeats all of it, then adds the first response's content and the tool's result.